**Production and sandbox accounts behind the same MCP URL**

A team might hold two issue tracker accounts, `acme-prod` and `acme-sandbox`, that share an MCP server URL. Since a Claude Managed Agents session picks a single credential per server URL, the accounts belong in different vaults, and each session references just the vault it needs. Each vault holds its own workload authorization grant credential (type `wag`, beta), with the account identifier in `aud_tenant`. These Python SDK calls create the two vaults:

```python
prod = client.beta.vaults.create(display_name="acme-prod")
sandbox = client.beta.vaults.create(display_name="acme-sandbox")
print(prod.id, sandbox.id)
```